Marcus, a freelance web developer, tends to type a one-line request, see the result, add a detail, and repeat a dozen times. The output often misses what he meant, and sessions run long.

Anthropic recommends a different habit for Claude Opus 4.7 in Claude Code: treat it like a capable engineer being delegated to rather than a pair programmer guided line by line. In practice, the task gets specified up front, in the first turn. A well-specified description covers four things: intent, constraints, acceptance criteria and relevant file locations. Marcus would state why the change is needed, what limits apply, how to tell it is finished, and which files matter, all in his opening message.

Anthropic's reasoning is that this context lets Opus 4.7 deliver stronger outputs, while ambiguous prompts conveyed progressively across many turns tend to reduce token efficiency and, sometimes, overall quality.